A Claude Managed Agents webhook handler does three things with each verified delivery. It switches on `data.type`, fetches the resource by its named ID (such as `data.session_id`) to get current state, and returns a 2xx response. This body of a Python Flask route uses the beta SDK methods, with `notify_user` as application code:

```python
event = client.beta.webhooks.unwrap(
    request.get_data(as_text=True),
    headers=dict(request.headers),
)
data = event.data
match data.type:
    case "session.status_idled":
        session = client.beta.sessions.retrieve(data.session_id)
        notify_user(session)
return "", 204
```